# Decision guide: which activity shows that something was removed or switched off?

Claude's Compliance API (`GET /v1/compliance/activities`) accepts an `activity_types[]` filter. For alerts about spend limits and telemetry destinations that have stopped being in effect, the right type depends on the question.

| Question | Activity type |
|---|---|
| Did someone remove an org-level spend limit? | `platform_spend_limit_deleted` |
| Was a telemetry destination deleted? | `platform_telemetry_destination_deleted` |
| Was a destination turned off because deliveries failed? | `platform_telemetry_destination_auto_disabled` |

**Choose `platform_spend_limit_deleted`** to learn that a limit is gone. A limit that was merely snoozed is reported under `platform_spend_limit_updated`, so a filter on deletions alone misses snoozes.

**Choose `platform_telemetry_destination_deleted`** to learn that a destination, the registered endpoint that receives telemetry, was deleted. The event identifies it by `telemetry_destination_id`.

**Choose `platform_telemetry_destination_auto_disabled`** when the alert should prompt someone to act. After failed deliveries the destination is disabled automatically, and it gets no telemetry until an administrator enables it again. This event also uses `telemetry_destination_id`, a tagged ID like `"tdst_01HX..."`.

An alert on automatic disabling is more useful when it quotes `trigger`. The value `"redirect"` means the endpoint answered with an HTTP redirect. With `"sustained_failure"`, deliveries failed for longer than Anthropic allows. `"invalid_address"` adds a second condition to that same long failure, namely that the hostname does not resolve to a public address. The fourth value, `"unspecified"`, names no particular reason.

Deletion and automatic disabling call for different responses. A disabled destination is waiting for an administrator to enable it, whereas a deletion event says the destination itself was removed.